**I've figured out what was wrong with my v2 prompt in Managed Agents. Do I patch v2, or what's the usual next step?**

You don't patch v2, because Managed Agents versions are immutable. Calling `agents.update` with the corrected system prompt produces a new version, v3 in your case, under the same agent ID. In the Anthropic Python SDK, with `V3_SYSTEM` holding your fixed prompt:

```python
agent = client.beta.agents.update(AGENT_ID, version=agent.version, system=V3_SYSTEM)
```

Then put v3 through the same process as any candidate: score it against your labelled test set with sessions pinned to it, compare with the version production uses, and promote it by changing the pinned version in your config through normal review. Callers pinned to v1 stay there until then.